`crossbeam-ecosystem-prospecting` is the Crossbeam Skills plugin's skill for turning a company's partner ecosystem into a ranked, reasoned prospecting list. It crosses the company's prospects against its partners' customers. The result, as the Claude marketplace listing describes it, identifies the prospects worth working now, gives the reason for each one, and shows the warm way in.